**Comparison: Standalone Skills and Skills That Enhance an MCP Integration**

Anthropic's "Complete Guide to Building Skills for Claude" addresses two kinds of builder: those writing standalone skills and those adding skills to an MCP integration. In both cases a skill is a set of instructions for Claude, kept in a folder, that covers a specific task or workflow.

| | Standalone skills | Enhancing an MCP integration |
|---|---|---|
| Recommended reading | Fundamentals, Planning and Design, categories 1-2 | "Skills + MCP" section, category 3 |
| Technical requirements | Shared between both paths | Shared between both paths |

**What is particular to MCP builders.** The guide describes skills as a further layer for people building MCP integrations. That layer helps turn raw tool access into reliable, optimized workflows.

**What the guide says of skills in general.** Skills work well alongside capabilities that are built into Claude, with code execution and document creation given as examples.

**What the guide teaches both groups.** Its contents include patterns for standalone skills as well as for MCP-enhanced workflows, along with patterns that Anthropic has seen work well across different use cases. Technical requirements and best practices for structuring a skill are covered, as are testing, iteration and distribution. The material is intended for a skill built for personal use, for a team or for the community.